**Worked Example: A Session with Claude's Roam Research Connector**

Suppose a Roam Research user keeps reading notes in one graph and wants Claude to gather them onto a summary page. The tools below are matched to each stage by their names, as an illustration.

**Setup.** The user adds the Roam Research connector, signs in to Roam, and picks the graph or graphs for Claude to use, in this case the reading graph. The connector's tools include `list_graphs` and `setup_new_graph`.

**Guidelines first.** The connector's listing states that Claude loads a graph's guidelines when it starts work in that graph. Those guidelines hold the user's naming conventions, page structure and recorded preferences, and loading them is meant to make reads and writes follow the user's actual Roam habits instead of a generic format. The tool list includes `get_graph_guidelines`.

**Gathering the notes.** For finding material, the connector has `search`, `search_templates`, `roam_query` and `datalog_query`. For retrieving particular items, it has `get_page`, `get_block`, `get_backlinks` and `get_comments`.

**Writing the summary.** A new page and its contents correspond to `create_page` and `create_block`. Revisions correspond to `update_page`, `update_block` and `move_block`, and removals to `delete_page` and `delete_block`. A remark could use `add_comment`, and a line in the daily note could use `append_to_daily_note`.

**Review.** The user then inspects the result. All of Claude's changes through the connector carry a distinct "(AI)" author in the graph, so the new page and any edited blocks are easy to find and review.